**Q: Same setting, conflicting values in an `mcp_toolset`. Who wins?**

The most specific source does. For each tool, Claude's MCP connector (beta, Messages API) resolves a setting in this order:

1. The tool's own entry in `configs`, the per-tool overrides.
2. `default_config`, which applies to the whole toolset.
3. The system defaults, `enabled: true` and `defer_loading: false`.

Suppose `default_config` says `"enabled": false` and `configs` says `"create_event": {"enabled": true}`. The `create_event` tool is on, since its entry outranks the set-level value. Tools without an entry take `false` from `default_config`. Neither place mentions `defer_loading`, so the system default of `false` fills it in for all of them.